**We accepted our private offer for Claude Platform on AWS this morning, yet the Claude Console shows nothing about HIPAA. Broken, or am I too early?**

Quite possibly too early. The **HIPAA compliance** card can take a day or more to show up in the Claude Console after a private offer is accepted.

While you wait, confirm the three conditions for enabling HIPAA readiness there. The organization needs an active private offer for Claude Platform on AWS, it must have no Zero Data Retention (ZDR) arrangement, and you must sign in with the Admin role. Should the organization miss a requirement, or the card still fail to appear, contact your Anthropic account representative or the Anthropic sales team. Note that enabling is permanent and applies to the entire organization.